**Controller here. What does Anthropic's accounting team actually use Claude Cowork for?**

Alice Fong's May 2026 article on Anthropic's finance team lists three uses. The accounting team runs GL-to-subledger (general ledger to subledger) and bank reconciliations in Claude Cowork, with breaks, the items that don't match, classified and reviewer commentary drafted as a first pass. Flux analysis, the review of fluctuations in balances, runs on all three financial statements. In addition, anyone on the team can ask Claude a question in Slack and get a sourced answer. Fong herself works in corporate finance and strategy and gives these as examples from her colleagues in the CFO organization.